A help-desk product uses Claude to sort tickets into billing, bug or account, and also to draft a reply. The developer scores both steps by searching the output for expected strings. The sorting scores look sensible, but good replies keep failing because they are worded differently from the sample.

He is using a programmatic check: code that tests for an exact match, a contained substring, JSON that validates against a schema, a label from a fixed set, code that compiles or a test that passes. Such checks are deterministic and free. They fit constrained outputs, meaning a number, a closed-set label, structured data or a pass/fail, so the ticket label is a good use. Free-form prose has many valid phrasings, which makes the check brittle there. The drafted replies should go to a judge, a model call that assesses the output.